**Moving a desktop agent off the throwaway machine**

A prototype built on Claude's beta computer toolset (Python or TypeScript SDK) needs hardening before it runs anywhere that isn't disposable. Most of that work lands on your deployment and on your driver, the class controlling the desktop: isolating the desktop, keeping terminals, run dialogs and launchers off it unless required, refusing input it shouldn't honor, and distrusting whatever the screen shows. The security considerations for the computer use tool remain in force too. One step of the five is applied by the SDK, and only through a callable that you supply: gating real-effect actions with `confirm`.